**Code review: an MCP server that asks for an API key in a form**

This review applies the design in Model Context Protocol (MCP) proposal SEP-1036 (2025-07-22). The proposal is Final and kept as a historical record, so the author should also check the current MCP specification and changelog. The server under review sends this elicitation request, a request for input from the user:

```json
{
  "jsonrpc": "2.0",
  "id": 1,
  "method": "elicitation/create",
  "params": {
    "mode": "form",
    "message": "Please provide your API key",
    "requestedSchema": {
      "type": "object",
      "properties": { "apiKey": { "type": "string" } },
      "required": ["apiKey"]
    }
  }
}
```

**Shape: correct.** The `mode` field in `params` is the only thing SEP-1036 changed in form requests, and it is set properly. The same structure would be fine for a username.

**Content: change requested.** Form mode is in-band, which means the answer travels through the MCP client. Elicitation in the 2025-06-18 specification was intended for non-sensitive information. API keys, passwords and other credentials must never pass through intermediary systems, and SEP-1036 calls requesting API keys this way insecure.

**Suggested fix.** Use the `url` mode that SEP-1036 added to elicitation. The server points the user to a trusted URL, the user enters the key in a browser, and the MCP client is bypassed:

```json
{
  "jsonrpc": "2.0",
  "id": 2,
  "method": "elicitation/create",
  "params": {
    "mode": "url",
    "elicitationId": "550e8400-e29b-41d4-a716-446655440000",
    "url": "https://example.com/connect",
    "message": "Please enter your API key on this page to continue."
  }
}
```

The same finding would apply to a form used for third-party OAuth authorization or for payments, the other sensitive cases that URL mode covers and form mode cannot.